**I assumed anyone with a Claude account could log in to my new app as soon as I created it. Which failure should my code expect before we publish?**

Plan for `access_denied`. A new Sign in with Claude app starts in testing, and only people on its **Test users** list can sign in. Someone who isn't listed sees a message that the app is in testing. If that person then returns to your app, the app receives `access_denied`.

To let a specific person in, add their Claude account email address under **Test users** on the app's **Settings** tab in the Claude Console. The list holds up to 10 people, and the app's creator is already a test user. Sign in with Claude is in beta.